Rippit is a plugin listed on the Claude marketplace. It gives Claude a data platform to work on, covering three jobs with large datasets: loading the data, storing it and running bulk AI analysis over it. The listing summarizes the plugin in one line: "Load, store and run bulk AI analysis on large datasets, with every row read."